**Why a managed MCP server switched back on**

Users of Claude Desktop on 3P (third-party) may find that an organization-pushed MCP server they turned off is running again, that a tool they blocked is usable, or that their device sign-in has been reset. One cause is a rename: users' own choices start over when an administrator changes the required, unique `name` string of the server's entry in the `managedMcpServers` managed-configuration key.